`facebook-ads` is a component of the Facebook Ads by Markifact plugin in the Claude marketplace. It is for working with Facebook Ads through Markifact, where Facebook Ads means Meta Ads Manager, including Instagram ads. Its listed uses include Facebook Ads reports, account audits, reviews of creative fatigue and wasted spend, audiences and lead forms.